A supergroup ID is the key that the Telegram plugin for Claude Code uses for groups. It is a negative number with a `-100` prefix, for example `-1001654782309`, and the Telegram UI does not show it. One way to find it is to add @RawDataBot to the group temporarily, since that bot dumps a JSON blob including the chat ID. Another is to add your own bot and run `/telegram:access` to see recent dropped-from groups.